**Q: I plan to ship a tiny MDM profile with just the download restriction for Claude Desktop. One key can't have side effects, can it?**

It can. A Claude Desktop profile or policy delivered through device management changes how WSL sessions and shell commands in Code sessions work on the device, and that holds even when `remoteFileDownloads` is its only key. Plan for those changes before rollout, not just for the limit on files downloaded from SSH hosts and WSL.

The version matters too. Get every device to Claude Desktop 5.1231.0 or later first, because on earlier Windows and Linux versions a profile or policy with this key can turn off other settings, including your inference provider or bootstrap keys.